A client reading a Claude API stream may see a `content_block_start` followed by a `content_block_stop` with no delta between them, after which a different model supplies the answer. Earlier events remain valid, since none are taken back, and the second attempt runs on the stream that is already open. With server-side fallback (beta) in use, a refusal has been handed to a fallback model, and that pair of events is the `fallback` block.